Did the rewritten prompt make things better? The same question comes up when a Claude app gains a new tool or switches to a different model. Answering it requires a measurement of how well the app works, and for that reason the usual moment to create one is right before the modification is made. The measuring instrument is called an eval: a set of inputs, a means of running the app on them, and a grading method. Developers using the `claude-api` skill can build one through `/claude-api build-eval`.